To let a field be null on Claude Opus 5.6, list the field's original schema and `{"type": "null"}` together in an `anyOf`. Standard JSON Schema matters here, because strict tool use and structured outputs on this model reject most nonstandard keywords with a 400 error. Cleaning up a tool's schema is best saved for new conversations, since altering it counts as an edit under the check that `tools` before a returned thinking block haven't changed. The keyword that the `anyOf` form replaces is `nullable`.